**Walkthrough: a Python settings file for a router that still uses Claude Sonnet 5.5**

This application config holds the values a model router needs for the legacy Claude Sonnet 5.5.

```python
SONNET_5_5_IDS = {
    "claude_api": "claude-sonnet-5-5",
    "bedrock": "anthropic.claude-sonnet-5-5",
    "bedrock_runtime": "global.anthropic.claude-sonnet-5-5",
    "google_cloud_google_managed": "claude-sonnet-5-5",
    "google_cloud_anthropic_managed": "claude-sonnet-5-5",
    "microsoft_foundry": "claude-sonnet-5-5",
    "claude_platform_on_aws": "claude-sonnet-5-5",
}
MIN_CACHEABLE_TOKENS = 512
LONG_BATCH_BETA = "output-300k-2026-03-24"
```

The ID map is keyed by platform because only Amazon Bedrock and Amazon Bedrock (bedrock-runtime) use prefixed IDs. `MIN_CACHEABLE_TOKENS` records the shortest prompt that prompt caching accepts on Claude Sonnet 5.5.

`LONG_BATCH_BETA` is a beta header for the Message Batches API. It allows up to 300k output tokens on Claude Sonnet 5.5, against 128K on the synchronous Messages API. The same header covers Claude Opus 5.5, Claude Opus 5, Claude Opus 4.8, Claude Opus 4.7, Claude Opus 4.6, Claude Sonnet 5, Claude Sonnet 4.6, and Claude Haiku 5.5, so the router attaches it only for those models.

Besides Claude Sonnet 5.6, the router can send work to three current models, each with a 1M-token context and 128K max output. Prices are input / output per million tokens, effort is the parameter that steers how much an adaptive model thinks, and defaults apply to the Claude API.

- Claude Haiku 5.5 starts from $0.10 / $0.50, uses adaptive thinking, defaults to `medium` effort, and has a June 2026 knowledge cutoff.
- Claude Opus 5.6 costs $4 / $20, keeps adaptive thinking always on, defaults to `medium`, and has an October 2026 cutoff.
- Claude Fable 5.2 costs $8 / $40, also keeps adaptive thinking always on, defaults to `high`, and has a June 2026 cutoff.